**Q: How much can the leads of the MCP Core Primitives WG decide on their own? Could they just pick a technical design or close my SEP?**

They can close an in-scope SEP, but they can't choose a design alone. In the Model Context Protocol's Core Primitives Working Group, the WG Leads act autonomously on meeting logistics and scheduling, on prioritizing proposals within the group, and on triage and closure of in-scope SEPs. For SEP triage and closure they must document their rationale. Technical design within the group's scope works differently, since it is decided by WG consensus. Approving new WG Members is also not listed as a Lead decision: it goes through WG Member sponsors.